**Our prompt mentions /mnt/session/outputs/, and we now host the container**

*We run Claude Managed Agents tool execution on our own machines. The system prompt is inherited from a cloud setup and still says "save results to /mnt/session/outputs/". What do I change?*

Replace that path, because a self-hosted sandbox doesn't have the directory, and its worker uploads no deliverables for the Files API to serve. Pick an output directory under the agent's working directory, and name it in the system prompt by its full path instead of a relative one.

Retrieval becomes your job as well: your own code collects the files from the directory you named. The cloud pattern of listing and downloading captured outputs through the Files API isn't available for this sandbox.